**Q: I've been calling the chat project analytics endpoint once per day and stitching a month together myself. Can it aggregate a range for me?**

It can. On Get Chat Project Usage (`GET /v1/organizations/analytics/apps/chat/projects`, for Claude Enterprise organizations with a `read:analytics` key), send `starting_date` in place of the single-day `date` parameter. That switches on rollup mode, where the response has one row per entity covering the entire range.

`starting_date` is a UTC date in YYYY-MM-DD form, the day itself is included, and it cannot fall before 2026-01-01. Choose either `date` or `starting_date`; the two don't go in the same request.

```bash
curl "https://api.anthropic.com/v1/organizations/analytics/apps/chat/projects?starting_date=2026-03-01&ending_date=2026-04-01" \
    -H "Authorization: Bearer $ANTHROPIC_API_KEY"
```

Here the exclusive `ending_date` makes the window all of March.